# Signaling and Media Connections Compared: The Zoom Plugin's RTMS Bot

The example bot for Zoom's Real-Time Media Streams (RTMS) in the Zoom plugin (`partner-built/zoom-plugin`) holds two WebSockets. The signaling socket carries an authenticating handshake, and the media socket carries the meeting streams. Each has its own connect-with-retry function.

| | Signaling | Media |
|---|---|---|
| Retry function | `connectSignalingWithRetry(signalingUrl, sessionKey)` | `connectMediaWithRetry(mediaUrl, signalingWs)` |
| Single attempt | `connectSignalingSocket` | `connectMediaSocket(mediaUrl)` |
| Attempt limit | `config.connection_max_attempts` | the same setting |
| Wait between attempts | fixed `config.connection_retry_delay_ms` | the same setting |
| When all attempts fail | throws an error | throws an error |

The retry logic is shared in shape. Neither loop lengthens its delay from one attempt to the next, and neither waits after the last attempt. The signaling version ends by throwing this error:

```javascript
throw new Error(
    `Failed to connect signaling WebSocket after ${config.connection_max_attempts} attempts`
);
```

On the signaling side, success has a specific meaning. The socket opening is not enough, because the attempt resolves only on a `handshake_response` message with a `'success'` status:

```javascript
if (msg.status === 'success') {
    resolve(ws);
} else {
    ws.close();
    reject(new Error(`Handshake failed: ${msg.error}`));
}
```

On the media side, success triggers two follow-up calls in a set order, the subscription first and the keep-alive second:

```javascript
const ws = await connectMediaSocket(mediaUrl);
subscribeToStreams(ws);
setupKeepAlive(ws);
return ws;
```

`subscribeToStreams` requests every stream on offer by sending `{ type: 'subscribe', streams: ['audio', 'video', 'transcription', 'share', 'chat'] }` as JSON over the media WebSocket, five streams in total.